# Design note: keeping an agent UI alive during a Claude tool loop

**Problem.** Our drafting agent, built on the Claude API, thinks, calls tools and then submits a long document as the input to a user-defined tool. Users see long quiet stretches. Three mechanisms address different stretches.

**1. Progress notes from the model.** Some Claude models write short notes between tool calls about what they are doing. The `display` field on the thinking configuration can stream those notes, and this option is the one intended for agent interfaces. We will confirm that our model writes them before depending on it.

**2. A status line from the application.** Our own code knows which tool is active, so the UI will show its name in a status line. This requires nothing from the model. A voice version of the product would do the equivalent by speaking a brief holding phrase at the start of a tool call.

**3. A live view of the long input.** Eager input streaming, also called fine-grained tool streaming, applies to user-defined tools. With it, the application can display a lengthy tool input as the model composes it. We will use it to render the document progressively.

**Constraints on mechanism 3.**

- The streamed input may turn out to be invalid JSON. The tool must not run until the application has accounted for that possibility.
- Whatever happens early has to be reversible. A preview that can be cleared is acceptable. Publishing or sending the document while it is still being written cannot be undone, so those actions wait.